An engineering manager already has a pivot table of machine failures. It tells him which motor lost the most time, but not what to do about it. He asks what a ranking from Claude would add that his analyst cannot produce in a few clicks.

The bad actor mode of the breakdown-diagnosis skill in the Claude for Manufacturing plugin answers with one column: the recurring theme from close-out notes, included where the notes support one. The skill calls this its differentiated column and gives an example. A ranking that says "spindle motor, 412 minutes, 6 events" is a spreadsheet. One that adds "four of six close-out notes mention coupling alignment" is a recommendation. Minutes and event counts show the manager which asset hurts, while a cause repeated across the close-out notes shows him where to look.